# How to Run a Bootstrap-Then-Interview Threat Model with the Claude Agent SDK (Python)

This procedure follows the Claude Cookbook vulnerability detection agent (April 22, 2026). One `ClaudeSDKClient` session takes two turns: a draft from code, then a refinement from the application owner's answers. Get authorization before aiming it at real code.

```python
MODEL_NAME = "claude-opus-4-7"

tm_options = ClaudeAgentOptions(
    model=MODEL_NAME,
    cwd=str(TARGET_DIR),
    system_prompt={"type": "preset", "preset": "claude_code", "append": ENGAGEMENT_CONTEXT},
    allowed_tools=["Read", "Write", "Edit"],
    disallowed_tools=["Bash"],
    permission_mode="acceptEdits",
)

async with ClaudeSDKClient(options=tm_options) as tm_agent:
    await tm_agent.query(BOOTSTRAP_PROMPT)
    draft_tm = await collect(tm_agent.receive_response())
    await tm_agent.query(INTERVIEW_PROMPT)
    await collect(tm_agent.receive_response())
```

`TARGET_DIR` is the folder holding the target `canary.c`, `ENGAGEMENT_CONTEXT` records the assessment's scope, and `collect` is a helper that drains the stream through its terminating `ResultMessage`.

1. **Bootstrap.** `BOOTSTRAP_PROMPT` asks for a draft and says not to write files yet. Section 5, "Open questions", lists what code cannot answer. In the sample run, `claude-opus-4-7` asked who supplies `argv[1]`, which separates local-only footguns from remote code-execution primitives, and what uid, capabilities or container the binary has, which sets the blast radius.
2. **Collect answers.** Use those questions as the agenda for the owner and place the replies in `INTERVIEW_PROMPT`.
3. **Interview.** The sample run called the built-in Write tool to save `THREAT_MODEL.md` in the target directory.
4. **Check the result.** The refined system context described `canary` as not network-facing, fed a fully attacker-controlled file, and running unsandboxed as the invoking user, so gaining control flow means executing code as that user. The assets table gained two high-sensitivity rows, the user's account and host integrity, and rated the input file low as data but the primary attack vector.